**Q: I'm new to building agents. What problem is Claude Managed Agents supposed to take off my plate?**

Anthropic's description of the Code w/ Claude 2026 session "How to get to production faster with Claude Managed Agents" names four kinds of work that building agents used to require. Developers spent development cycles on secure infrastructure, on state management, on permissioning, and on reworking their agent loops every time a model was upgraded. Anthropic treats these together as one layer and says that Managed Agents, which is offered on the Claude Platform, now handles that layer for developers.